Scalable multilingual support is one of the considerations Anthropic gives for choosing Claude over other LLMs when building a customer support chatbot. Claude can engage in conversations in over 200 languages. A company therefore does not need a separate chatbot for each language it supports, and it does not need an extensive translation process for each one either.